**Same or different? Claude Sonnet 5.5 beside Claude Sonnet 5.6**

Anthropic offers two recent Sonnet models. Claude Sonnet 5.6 is the current one. Claude Sonnet 5.5 (`claude-sonnet-5-5`) is its legacy predecessor, and developers who still call it should consider migrating. The comparison below sorts what carries over from what changes.

| Property | Claude Sonnet 5.5 | Claude Sonnet 5.6 | Verdict |
| :-- | :-- | :-- | :-- |
| Base input / output price per million tokens | $2 / $10 | $2 / $10 | Same |
| Prompt cache read rate | 5% of base input | 5% of base input | Same |
| Default effort on the Claude API | `high` | `medium` | Different |
| Reliable knowledge cutoff | June 2026 | October 2026 | Different |

*Effort* is the parameter that controls thinking depth, latency, and cost. Under adaptive thinking, where the model decides how much to think, effort steers that decision. A service that never sets effort therefore runs at `high` on Claude Sonnet 5.5 and at `medium` after it moves to Claude Sonnet 5.6.

The *reliable knowledge cutoff* is the date through which a model's knowledge is most extensive and reliable. Migrating moves it four months later. On Claude Sonnet 5.5, the training data cutoff is June 2026 as well.

The 5% cache read rate is shared with Claude Opus 5.5 and Claude Opus 5.6, but it is not universal. Claude Fable 5.2, Claude Fable 5.1, Claude Mythos 5.2, and Claude Mythos 5.1 bill cache reads at 2.5%, and other models bill them at 10%.

There is time to test these differences. Claude Sonnet 5.5 was released on September 28, 2026, is still available, and will be retired no sooner than September 28, 2027.